There is no need to submit findings a day early just to cover Anthropic's pickup delay. If a valid response file goes into `review-responses/` in your Case bucket before time runs out, it counts even when Anthropic's scheduled check reaches it later. Validity is the condition, and Anthropic doesn't tell you when a file is invalid, so check it yourself. The limit in question is the 7 calendar days that Enterprise Frontier Safeguards (beta) allows for responding to a Safety Case, Anthropic's request to investigate a set of messages.